Most requests from a real-estate valuation agent succeed, but some fail with a 400 error naming a tool that the developer's code never executes. The agent always appends "Continue your analysis" after returning its listings data.

The Claude API has client tools, which your code runs, and server tools, which Claude runs internally. One response can hold a client `tool_use` block together with a `server_tool_use` block that has no result block yet. In that case the reply must contain `tool_result` blocks and nothing else. Text after them ends the turn early, and if Claude called the server tool directly, the request fails with a 400 error that names the unresolved tool.

The agent should drop the extra sentence on such turns and keep the same `tools` array. For a directly called server tool, the API runs it on that request, and the next response begins with its result block.